**I want a progress UI that fills in each tool argument live while Claude streams. Will strict tools give me the arguments piece by piece?**

Sometimes. When you stream from the Claude API with a strict tool (one defined with `strict: true`, whose inputs follow your JSON Schema), the input can arrive one parameter at a time, or it can arrive all at once when the call ends. Two cases where the whole call comes at the end are requests with a JSON output format and requests that Inference hooks govern. Those are examples, so build the UI for both deliveries: update fields as parameters come in, and also handle a complete input appearing in one step with nothing shown beforehand.